**`--save` and `--from` in `axt-verify`**

`--save FILE` makes `axt-verify`, Anthropic's verifier for the Access Transparency transparency log (beta), write out verbatim the checkpoint it verified, a signed statement committing to all entries so far. `--from FILE` on a later run makes the log prove that it still extends that checkpoint. Archiving these files in storage you control, for example daily, gives the strongest evidence you can hold. Months later, a consistency proof from the archived checkpoint's tree size must lead to whatever checkpoint the log serves, or verification fails.